**Why the auto mode classifier may run on Claude Sonnet 5**

Claude Sonnet 5 became the model that Claude Code's client-side auto mode safety classifier used in place of a pinned Claude Sonnet 5.5 or Claude Opus 5.5. The change came with Claude Code 2.1.288 on October 2, 2026. It concerned pins naming either of those two models, set through `ANTHROPIC_DEFAULT_SONNET_MODEL`, which the classifier began to disregard.